For a smart-greenhouse controller, a C# developer has standardized on Microsoft's AI interfaces and wants Claude behind them, in a setup where tools can be called during a conversation. What does the wiring look like?

The Anthropic C# SDK implements `IChatClient`, the chat interface from `Microsoft.Extensions.AI.Abstractions`. After adding `using Microsoft.Extensions.AI;`, the developer calls `AsIChatClient` with the model name `claude-opus-5-6`, then `AsBuilder`, then `UseFunctionInvocation` to add function invocation, and finally `Build`. Requests go through `GetResponseAsync`, which takes the prompt and a `ChatOptions` object:

```csharp
using Anthropic;
using Microsoft.Extensions.AI;

AnthropicClient client = new();

IChatClient chatClient = client.AsIChatClient("claude-opus-5-6")
    .AsBuilder()
    .UseFunctionInvocation()
    .Build();

ChatOptions options = new();

Console.WriteLine(await chatClient.GetResponseAsync("When should tomatoes be watered?", options));
```

The options here are empty. Tools are supplied through the `Tools` property of `ChatOptions`.